**How to find your way through anthropics/claude-code-monitoring-guide**

The repository anthropics/claude-code-monitoring-guide on GitHub contains the Claude Code ROI Measurement Guide. It walks a development organization through telemetry setup, cost measurement, productivity tracking and the calculation of return on investment (ROI) for its Claude Code usage. The steps below pair each job with the files that serve it.

**Step 1: Read the main guide.** Open `claude_code_roi_full.md` first. The README names it as the complete implementation guide and sends new readers there for detailed setup instructions, real-world examples and actionable insights for their organization.

**Step 2: Locate the telemetry configuration.** Telemetry is the usage data collected for measurement, and the guide provides a complete Prometheus and OpenTelemetry configuration for it. Three files hold the Docker Compose and metrics collection setup:

```
docker-compose.yml
prometheus.yml
otel-collector-config.yaml
```

**Step 3: Look at example reports.** The file `sample-report-output.md` shows examples of the automated reports, so you can see the kind of output that the reporting produces.

**Step 4: Use the report prompt.** A prompt template for generating productivity reports is stored in `report-generation-prompt.md`. The guide's automated reporting works through an integration with Linear, which the README lists as the way to get comprehensive productivity reports.

Beyond the first step, which the README recommends as the starting point, this order is a convenient reading sequence, and the detailed instructions are in `claude_code_roi_full.md`.